**Worked example: an investment committee deck from Claude's `pptx` skill**

An analyst has `portfolio_data`, a dictionary of totals and performance metrics, and `portfolio_df`, a pandas table of holdings. The goal is a committee presentation built in Python as in the Claude Cookbook's financial Skills notebook (Anthropic SDK 2.0.0 or later, model `claude-sonnet-5-5`).

The numbers are prepared before Claude sees them. Python picks the largest positions and format specifiers such as `:,.0f` and `:.2f` fix how each value appears. The same objects feed the companion Excel workbook, so both files draw on one set of data.

The prompt opens with the slide count, then gives each slide a title, content and layout. This excerpt shows slide 2 and the closing line:

```python
top_holdings = portfolio_df.nlargest(5, "market_value")
holdings = ", ".join([f"{h['ticker']}: ${h['market_value']:,.0f}" for h in top_holdings.to_dict("records")])

investment_deck_prompt = f"""
Create a 5-slide investment committee presentation:
Slide 2 - Portfolio Overview:
- Title: "Portfolio Performance Summary"
- Two-column layout:
Left - Key Metrics:
• Total Value: ${portfolio_data["total_value"]:,.0f}
• Sharpe Ratio: {portfolio_data["performance_metrics"]["sharpe_ratio"]:.2f}
Right - Bar chart of top 5 holdings by value:
{holdings}
Use professional investment presentation design.
"""
```

The complete prompt also describes a title slide, a pie chart slide called "Asset Allocation & Diversification", a "Risk Metrics & Analysis" slide and a "Strategic Recommendations" slide. The design sentence at the end applies to the deck as a whole.

The prompt is sent with `[{"type": "anthropic", "skill_id": "pptx", "version": "latest"}]`, the list that chooses Anthropic's PowerPoint skill. A deck of these five slides is expected to take 1-2 minutes to generate.